Editing the `tools` entry is only half of the work when a desktop agent leaves `computer_20251124` for the computer toolset on its way to Claude Opus 5.5. The agent loop, meaning the code that runs each requested action and replies, also breaks: the action now arrives in the `tool_use` block's `name` instead of `input.action`, and each `tool_result` must echo `"toolset_name": "computer"`. Both sets of changes can be tried before switching models, because Claude Opus 5 accepts the old tool as well as `computer_toolset_20260801`.